Two Python files sit in the repository of a crossword-construction agent: one for the server that waits for new sessions, one baked into the container image. A new maintainer wants to know why only the first reads a key.

This is the sandbox-per-session pattern of Claude Managed Agents (beta) with the Python SDK. The host file calls `client.beta.environments.work.poller()` with the environment key, the credential that gives access to every session in the environment, and claims sessions from the queue. The container file builds a plain `AsyncAnthropic()` client and calls `handle_item()` on an `EnvironmentWorker`, which authenticates with `ANTHROPIC_WORK_SECRET`.

```python
# host
AsyncAnthropic(auth_token=environment_key)
# inside the sandbox
AsyncAnthropic()
```

Between them is the launcher. It takes the secret from the claimed work item and forwards it into that session's sandbox. It never forwards the environment key or the team's API key.